**The `context_management` response field**

`context_management` is a field on the `BetaMessage` object returned by the Claude API's beta Messages API (`POST /v1/messages`). Its value is either a `BetaContextManagementResponse` or null. It gives information about the context management strategies applied during the request. Inside it, `applied_edits` lists the edits that were applied, with types such as `clear_tool_uses_20250919` and `clear_thinking_20251015`.